Zoom refresh tokens are to be treated as rotating credentials, says the OAuth 5-Minute Preflight Runbook in the partner-built Zoom plugin for Claude. The new refresh token returned by a refresh response has to be persisted, so the latest one is stored after each refresh. The runbook warns that using stale refresh tokens causes intermittent auth failures later.